**Claude Code hooks can be HTTP endpoints, LLM prompts or subagents, so I can use any of those for SessionStart, right?**

Not for this event. Although Claude Code hooks in general can be shell commands, HTTP endpoints, MCP tool calls, LLM prompts, or subagents, `SessionStart` accepts just two handler types: `type: "command"`, which runs a shell command, and `type: "mcp_tool"`, which calls an MCP tool. The other types are not supported there.

So whatever you want to happen when a session starts or resumes, such as loading recent codebase changes or setting environment variables, has to be written as one of those two. With a command hook, the event's JSON input arrives on stdin.